**No data** and **Disabled** are two of the states that the Claude Console's **Delivery** column can show for an OpenTelemetry destination (an OTLP endpoint that receives Claude API spans); the other two are **Healthy** and **Failing**. **No data** says that the API has not yet tried a delivery. **Disabled** says that the destination receives no spans, and hovering over it reveals why. Any of the four states can be up to a minute behind.